**Q: One of our PRs deserves more than a table row on the project-artifact page. Is there a standard layout for that?**

Yes. The project-artifact skill supplies an HTML fragment for a per-PR write-up, pasted under the Workstreams table. Its parts are What landed, Verification, a collapsible "Confirmed findings (fixed in this PR)" table of bugs and fixes, Commits, and Files. It opens with a heading like this:

```html
<h2>PR 1.0 — <a href="#">#NNNNN</a> · short title <span class="pill now">in review</span></h2>
```

The status pill uses the `.pill.*` classes in the template's CSS. `in review` takes `now`, while `merged`, `tested ✓` and `verified ✓` all take `done`.